# The filesystem of a self-hosted Managed Agents sandbox

In Claude Managed Agents (beta on the Claude API and Claude Platform on AWS), a `self_hosted` environment is served by a worker, a process on your host that claims sessions from a queue and runs the agent's tools. The paths in such a sandbox differ from those in Anthropic's cloud sandboxes.

**The working directory.** A worker uses the current directory unless told otherwise. `/workspace` is not its default. That path appears in the self-hosted samples, and Anthropic's cloud sandboxes keep skills and repositories there. To choose a directory, pass `--workdir` to the `ant` CLI worker, or set `workdir` in an SDK (`Workdir` in Go).

**Skills.** The agent's skills are downloaded to `<workdir>/skills/<name>/`, so their location moves with the working directory. When that directory is something other than `/workspace`, update the agent's system prompt so that Claude can locate the skill files. A skill can contain executables that the agent runs directly. Both the CLI worker and the SDK workers keep the executable permissions recorded in the skill bundle during extraction. Anyone who downloads skills by their own means has to set those permissions too.

**Memory stores.** Each memory store attached to the session is copied locally to `/mnt/memory/<store>/`, with one directory per store, for example `/mnt/memory/user-preferences/`. The session's memory store resource reports the full path in `mount_path`. Java and PHP name the field `mountPath`, and C# and Go name it `MountPath`.

**Outputs.** `/mnt/session/outputs` does not exist in a self-hosted sandbox. On Anthropic's cloud sandboxes, the session's system prompt directs the agent to copy final deliverables into it. Self-hosted environments get a system prompt without that instruction. Finished files remain where the agent wrote them, typically under the working directory, and the worker does not upload them.